**Decision guide: what to do if you relied on Claude Sonnet 4 or Claude Opus 4**

Anthropic's changelog entry of June 15, 2026 retired Claude Sonnet 4 and Claude Opus 4. It described two paths for people who had been using them, and the right one depends on why the model was in use.

**Does your application still call either model on the Claude API?** If so, leaving it unchanged is not workable. According to Anthropic, every request to Claude Sonnet 4 or Claude Opus 4 on the Claude API now returns an error, and the application needs a different model ID, which is the identifier that names the model a request goes to.

**Do you need a working Claude model in its place?** Switch to another model. Anthropic's recommendation at the time of the retirement read: "We recommend Claude Sonnet 4.6 and Claude Opus 4.8."

**Are you a researcher who needs the retired models themselves?** Anthropic named a separate route for this group. Researchers can ask for continued access to Claude Sonnet 4 and Claude Opus 4 through the External Researcher Access Program.

The two paths lead to different models. Following the recommendation moves an application to Claude Sonnet 4.6 or Claude Opus 4.8, while the External Researcher Access Program is where a researcher requests continued use of the two models retired in the June 15, 2026 announcement.